**What exactly did Anthropic vary when it tested whether Claude Sonnet 5.5 asks its advisor for help?**

Two things, giving four configurations: the effort level (`high` or `xhigh`), and whether the request carried the system prompt that the advisor tool documentation suggests for coding tasks. The advisor tool lets one model consult another, here Claude Opus 5.5. The check ran on September 24, 2026, with one attempt on each of 20 SWE-bench Pro problems.

| Effort | Without prompt | With prompt |
| --- | --- | --- |
| `high` (default) | 0 of 20 | 0 of 20 |
| `xhigh` | 3 of 20 | 4 of 20 |

The cells count problems on which Claude Sonnet 5.5 consulted. The suggested prompt changed nothing at `high` and added one problem at `xhigh`.